Overnight, a podcast-transcript tagging job sends thousands of calls to the Claude API through a message queue. When a call fails, the worker pushes the error's body onto a dead-letter queue and discards everything else. The developer wants each failure tied to the exact request that caused it and is about to rewrite the worker to capture response headers too.

The rewrite may be unnecessary. A request ID identifies an individual API request, and the Claude API already returned it in the `request-id` header. On August 19, 2025, error response bodies began including the request ID directly as well. The header stayed in place, so a failed call offered the ID in two locations.

Error bodies queued from that date onward should already hold the ID, and the developer can read it from them. Code that reads the `request-id` header needs no change.